A weekly digest, a project recap, or a single summary can be built by merging several Meeting.ai meetings. Requests of that kind sit alongside requests to give a meeting a new name or to restructure, tighten, rewrite, or otherwise edit its notes. In the Meeting.ai plugin for Claude, listed in the Claude marketplace, the skill meant for all of these is meeting-ai-edit-notes.